**We're on Microsoft Foundry and Bedrock. Are Claude refusal categories a first-party-only or beta thing?**

Neither. Refusal categories, the labels that say why Claude declined a request, are stable on Microsoft Foundry and on Amazon Bedrock, including bedrock-runtime. They are also stable on the Claude API, Claude Platform on AWS, and Claude Models on Google Cloud, in both the Anthropic managed and Google managed forms.

The supported models are:

- `claude-fable-5-2`, `claude-fable-5-1`, `claude-fable-5`
- `claude-mythos-5-2`, `claude-mythos-5-1`, `claude-mythos-5`
- `claude-opus-5-6`, `claude-opus-5-5`, `claude-opus-5`
- `claude-sonnet-5-6`, `claude-sonnet-5-5`
- `claude-haiku-5-5`

Each model has its own safeguards, so the categories differ from model to model, and your code should handle every value.